Costs under 2% apart and identical results on the held quality gate can still hide a difference. When two versions of a Claude prompt produced those numbers, a partial-credit diagnostic shifted between them. The versions differed only in whether they included a forced-reasoning ritual. The conclusion, that the ritual was dead weight, came with two limits: it extends only to effects large enough for the test to see, and a tie is relative to the metric.